**Reviewing an untrusted directory's settings before moving into it**

Before a Claude Code session enters a directory you haven't trusted, you get to see which hooks, helper commands, allow rules, and additional directories that directory's settings would switch on. Say no, and nothing moves: the session stays where it was. This review appears, in v2.1.246 and later, in the trust prompt raised by `/cd`, the command that changes a session's primary working directory.